To sharpen a company's positioning and ideal customer profile, one marketing team gathered survey data and market research into a "voice of the customer" repository in Claude Projects and worked through the questions with Claude. This was among the internal uses that came with a rollout of Claude for teams to a 25-person staff. Anthropic's customer case study attributes the example to Section.